Before linking his accounts to an AI helper, a dental practice manager asks a simple question: will the helper be able to read the passwords he signs in with? He also wants to know what principles it was built on.

For Claude Duet, Anthropic's proactive agent app, the company says that it never directly sees the user's passwords or sign-in tokens. Its handling of credentials follows the design that Anthropic uses for Claude Managed Agents. On principles, Claude Duet draws on Anthropic's framework for trustworthy agents, which also guides agents like Claude Code and Claude in Chrome. Anthropic presents both points as part of years of security, safety, and privacy work on agents, covering its own agents and the infrastructure businesses use to run theirs.